The `--api-key-stdin` flag gives one run of the Claude Platform `ant` CLI its own API key. You pass the flag and pipe the key into the command, and that key overrides the one the CLI would otherwise read from the `ANTHROPIC_API_KEY` environment variable. The override covers that single run, so the variable itself does not have to be edited.